An IT administrator at a logistics company has just changed the settings her organization distributes centrally to Claude Code, Anthropic's agentic coding tool for the terminal. She wants each developer's session to begin only after it has fetched the current copy, and she would prefer that the tool not start at all if it cannot get one.

Claude Code 2.1.92 added a policy setting for this, named `forceRemoteSettingsRefresh`. With it set, the command-line interface blocks startup until the remote managed settings have been freshly fetched. Should the fetch fail, the CLI exits. The changelog calls this behavior fail-closed, meaning that a failure stops the program instead of letting it continue.

She sets the policy and warns her developers about the consequence: a failed fetch of the remote managed settings will end the launch with an exit.